A buyer looks through the plant's combined workbook for a supplier list among the core tables and cannot find one. In the claude-for-manufacturing plugin's consolidated dataset, supplier is a join key, not one of the five anchors (part, production work order, sales order, lot, asset), and it lives on `purchase_orders`, which has one row per PO line joined on part and supplier ID. The other non-anchor tabs are:

- `inventory`: one row per part per location
- `production_output`: good and scrap quantities
- `downtime_events`: one row per stoppage, joined on asset, with start, end and reason code
- `inspection_results`: one row per measurement vs spec, joined on lot or production work order
- `maintenance_work_orders`: one row per maintenance ticket, joined on asset
- `plan`: one row per part per date
- `ncrs`: one row per NCR (nonconformance report)